**When Claude's interactive theory-of-change diagram fits**

The interactive theory-of-change diagram that Claude draws in chat suits a team that knows what its program does but has never drawn why it works. The diagram shows a causal chain of boxes joined by clickable arrows. Filling in the boxes of a logic model is usually easy. The arrows are harder, because each one rests on assumptions that rarely get written down. For many teams, clicking through the arrows is the first time those assumptions are stated plainly.